`setup.enabled: false` switches the Anthropic Helm chart for MCP tunnels (research preview on Claude Platform, chart version 2.1.0) to manual provisioning. In this mode the chart makes no API calls, the setup component that would provision credentials does not run, and no cert-renew CronJob exists. The tunnel is created in the Claude Console, which also supplies its token and domain. This path suits operators who would rather not set up Workload Identity Federation.

```yaml
setup:
  enabled: false
```